A developer at an accounting software firm builds a tool that reads a Slack workspace's stored Claude settings, edits the instructions, and sends the whole settings object back. One field always comes back empty, and she has started writing code to strip it out in case it breaks the update.

The field is `reply_mode` in the Claude Tag API (beta, Claude Enterprise organizations only). It controls how Claude takes part in a channel, and a workspace always shows it as `null`. Sending it back that way is harmless:

```json
{"settings": {"reply_mode": null}}
```

For a workspace, `null` makes no change. The same holds for a channel that stores no reply mode. The stripping code is unnecessary in those two cases. The one target that refuses `null` is a channel that does store a reply mode, which returns `400`.